Twelve independent cinemas buy a showtime-blurb writer from one small vendor, which gives every cinema its own workspace and its own worker process. The developer wants to know what stops the worker for one cinema from acting in another cinema's workspace if a config value is wrong.

The answer depends on the cloud. On Claude Platform on AWS, IAM (identity and access management) policies name a workspace's Amazon Resource Name (ARN), so each worker's IAM principal can be limited to a single customer's workspace. A Claude Console session still covers the whole organization, and some Console pages bypass IAM checks.

On Claude Models on Google Cloud (Anthropic managed), IAM roles apply to all workspaces in the Google Cloud project. Separation between cinemas then depends on the application sending the right workspace ID, which it names in the base URL. On that platform the cinema-to-workspace lookup is the code to test.